The head of a finance team notices that his longest-standing Claude users know every feature, yet they pass along Claude's output with no more scrutiny than the newcomers. He had assumed that careful checking would come with experience.

Anthropic's AI Fluency Index finds otherwise. The behavior he is missing is Discernment, the set of behaviors around evaluating what Claude gives back. Discernment doesn't grow with tenure, and it doesn't transfer from familiarity with features. A person can become skilled at shaping requests through practice alone and still not question the results.

Discernment therefore has to be taught deliberately. If his training time is limited, this is where to concentrate it, for veterans as well as new hires. Anthropic's curriculum model does so by closing every Claude learning session with a Discernment check, a step in which learners question the output they just received.